`@inline` is the suffix that follows a mod's name in the Claude Code debug log when the mod was loaded with the `--plugin-dir` flag. Starting a session with `claude --debug-file ./mod-debug.log --plugin-dir ./first-mod`, for instance, makes the mod show up as `first-mod@inline`, as in the load line that begins `hooks module first-mod@inline loaded`.